**Conformance scenario for an MCP SEP: who writes it and who checks it**

The conformance scenario for a Model Context Protocol (MCP) Specification Enhancement Proposal (SEP) may be written by anyone: the SEP author, an SDK maintainer, or any other contributor. Two parties check the result. The sponsor, who is the Maintainer or Core Maintainer acting for the group that sponsors the SEP, confirms that the scenario exists and that the traceability file `sep-NNNN.yaml` covers every normative statement. The maintainers of the conformance repository review the scenario PR for technical correctness.